A 90K-token response, such as a long generated report, rules out exactly one current model on the Claude API. Outputs above 64K tokens and up to 128K fit within the max output of every current Fable, Opus and Sonnet model and of Claude Haiku 5.5. The three Claude Mythos models share the 128K limit, with access reserved for verified organizations. The model left out is Claude Haiku 4.5, alias `claude-haiku-4-5`, which stops at 64K output tokens.